**`match` plus `action`: the duplicate test for Claude Tag domain entries**

`match` and `action` together decide whether a domain entry duplicates another one in the same Bundle. When both are the same, the Claude Tag API refuses the request with `domain_already_exists`. The order of the lists inside `match` plays no part in the comparison. Field names vary by SDK: C# and Go use `Match` and `Action`, and Rust calls the first field `request_match`. The API is in beta and limited to Claude Enterprise organizations.